**An async function in your code doesn't turn on an API feature**

Defining a tool function as async is a choice about your own program. In the Python SDK, for instance, the async client pairs `async def` with the `@beta_async_tool` decorator. With the beta tool runner, Claude still waits for that function's result. Letting Claude proceed while a slow tool is busy is a separate Messages API feature that happens to share the word, async tools, and the runner has no support for it.